**Q: What should go into a system prompt for a Claude Code plugin agent?**

The agent-development skill in Anthropic's plugin-dev toolkit gives a checklist for the system prompt, which is the Markdown body of the agent file. State the agent's responsibilities specifically rather than in vague or generic terms. Lay out a step-by-step process for the work. Define the output format, so that what the agent returns is not left open. Include quality standards, and say how to handle edge cases and error cases. Finally, keep the whole prompt under 10,000 characters. The skill's list of mistakes mirrors these points: being vague, omitting process steps, leaving the output format undefined, skipping quality guidance and ignoring error cases.